Two people set up Claude access for an elevator-service company's fault-report assistant. One configured SPIRE Server, and the other filled in the Claude Console. The workload fetches its identity token without trouble, but Anthropic answers the exchange with `401` and `Authentication failed`.

In Workload Identity Federation, the first SPIRE-side suspect is the issuer value. SPIRE fills the `iss` claim of each JWT-SVID (its signed identity token) from the `jwt_issuer` server setting. Anthropic holds the URL registered as the federation issuer:

```json
{
  "name": "spire-prod",
  "issuer_url": "https://oidc-discovery.prod.example.com",
  "jwks": { "type": "discovery" }
}
```

A mismatch between `jwt_issuer` and that URL is the most common SPIRE-side cause of a failed exchange. The pair should decode a token, compare `iss` with `issuer_url`, and correct whichever is wrong. The authentication history page, `platform.claude.com/keys/workload-identity?tab=history`, shows the deny reason.